**Why a custom role already has Computer access or Routines**

A Claude Enterprise admin may find Computer access or Routines (the former name of Scheduled tasks) enabled on a custom role that nobody edited. When the organization has the feature on, any role containing Claude in Chrome, Chat and Cowork unified, Cowork, Claude Code, or Chat has it enabled, which preserves members' existing access. Both are also part of any role using "All generally available" or "All capabilities." To restrict one of them, open the role's Capabilities tab and switch it off under Remote sessions.